# Invoices and bills compared in the TRES matching skill

In the TRES Finance plugin for Claude Code, the `tres-invoice-bill-matching` skill links ledger transactions to invoices and bills held in a connected ERP (Xero, QuickBooks Online or NetSuite). The two document types follow different paths, because the TRES GraphQL schema, as the skill describes it, offers ready-made suggestions only for invoices.

| | Invoice | Bill |
|---|---|---|
| `balanceFactor` of the sub-transaction | Positive (inflow) | Negative (outflow) |
| Query for the document | `erpInvoices` | `erpBills` |
| Backend suggestions from a hash | `subTransactionToInvoiceMatchSuggestions` | None exposed in the schema |
| Embedded `suggestedSubTransactionMatches` | Yes | No |
| When the fallback search runs | Zero suggestions | Always |

Starting from a hash with an inflow, Claude is told to try the backend suggestions first, since they are pre-computed and ranked:

```graphql
subTransactionToInvoiceMatchSuggestions(
  subTransactionId_In: $subTxIds, minScore: 0.3, ordering: "-score", first: 10
)
```

Each result carries `score`, `confidenceTier` and `scoreBreakdown { txHashMatch primaryMatchFactors }`. An outflow skips this endpoint and goes to the fallback, a filtered search that Claude runs itself.

The same split appears when the user starts from a document number. An `erpInvoices` result embeds `suggestedSubTransactionMatches`, holding `score`, `confidenceTier` and the `subTransaction`, and the skill uses that as the ranked list. For a bill, Claude fetches only the metadata and moves directly to the fallback.

The lookup order follows the user's wording: `erpInvoices` first and then `erpBills`, reversed if the user said "bill". An `id` lookup that returns nothing is retried with `freeText: $userInput`.